**A shared Windows login at the front desk**

Three receptionists at a veterinary clinic share one Windows account, and all three have used Claude Desktop there. The appointment connector signs in by itself on the vets' personal PCs, yet never at the desk. The clinic uses an API key for its model provider.

Claude Desktop doesn't know who the user is when users sign in neither with a Claude account nor to a bootstrap server, and the organization uses an API key, a credential helper, AWS sign-in, an AWS profile, gcloud sign-in, or a Google credentials file for the model provider. **Auto-connect** (`oauth.autoConnect`, version 20.10192.0 or later, for managed MCP servers set to **Bring your own client**) then accepts the Windows account without comparing names.

If several people have used Claude Desktop under that Windows account, it doesn't try the sign-in. The receptionists sign in with a click.